**Q: I'm assuming the quarterly template in Anthropic's marketing plugin includes a budget request, since it's aimed at leadership. Correct?**

Correct. The Quarterly Business Review (QBR) template in the plugin's performance-report skill is a strategic review for leadership, and its seventh part is a budget request and allocation plan. The template has eight parts in all. It opens with the quarter's performance against goals and the year-to-date trajectory. Next come a channel ROI analysis, a campaign performance summary, and competitive and market observations. It then gives strategic recommendations for the next quarter, followed by the budget request and allocation plan, and it ends with key experiments and learnings.